# Worked example: tracing a conversation through the Java Brave Search chatbot

A developer wants to see how the parts of `brave-chatbot` cooperate. This Spring AI example is an interactive command-line application that uses Claude for language understanding and the Brave Search MCP Server for web search. MCP is the Model Context Protocol, and the client uses version 2025-11-25.

She builds the project and launches the jar. Running `./mvnw spring-boot:run` would open the same interactive chat session.

```bash
./mvnw clean install
java -jar ./target/ai-mcp-brave-chatbot-0.0.1-SNAPSHOT.jar
```

Her first question concerns a general Java concept, the kind that the chatbot can answer from built-in knowledge. Next she asks about recent news. The chatbot turns to Brave Search when it needs information from the internet, and it can merge material from multiple sources into one answer. The search server is the `brave-search` entry under `mcpServers` in `mcp-servers-config.json`. That entry runs `npx` with the arguments `-y` and `@modelcontextprotocol/server-brave-search@0.6.2`, and it sets `BRAVE_API_KEY` in its `env` block. The key must be kept secure.

Finally she types a follow-up that depends on the previous answer, and the chatbot can draw on earlier messages to handle it. One Spring AI `ChatClient` definition supplies both the tools and the memory:

```java
var chatClient = chatClientBuilder
    .defaultSystem("You are useful assistant, expert in AI and Java.")
    .defaultTools(SyncMcpToolCallbackProvider.builder().mcpClients(mcpSyncClients).build())
    .defaultAdvisors(MessageChatMemoryAdvisor.builder(MessageWindowChatMemory.builder().build()).build())
    .build();
```

The `defaultTools` call brings in the MCP tools through `SyncMcpToolCallbackProvider`. The `defaultAdvisors` call installs a `MessageChatMemoryAdvisor` built on `MessageWindowChatMemory`, which holds the conversation memory.